**Q: Let me make sure I've got this: in commerce-agents, an order id passing the provenance check still doesn't prove it's this customer's order?**

Right. The commerce-trust-safety skill in anthropics/commerce-agents says that an id having provenance, meaning the session recorded it, "does not make it theirs or ready." Two questions are left to the backend, which checks them against its own store. One is ownership: whether the principal, the authenticated party bound to the session, owns the record, be it an order, a ticket or a listing. The other is readiness: whether the step that a call depends on has already happened.